The release notes for a browser-testing tool are nearly done. One line says that the tool now supports Claude Opus 5.6 (`claude-opus-5-6`), and the maintainer wants to link the model's name to Anthropic's own introduction of it, not to the secondhand blog summary a contributor suggested.

Anthropic's launch post for Claude Opus 5.6 is on anthropic.com, at https://www.anthropic.com/claude-opus-5-6-and-sonnet-5-6. The address names Sonnet 5.6 as well, but it is the correct link for the Claude Opus 5.6 announcement. The model was released on December 21, 2026.

The maintainer uses that URL for the headline link. For contributors who need engineering detail, she adds two Claude Platform guides: "What's new," which reviews the capabilities and breaking changes in Claude Opus 5.6, and the migration guide, which covers moving code from an earlier model.